# Letter to a teammate taking over the advisor experiment

Hello Priya,

You are inheriting our trial of the advisor tool on Claude Platform, in which an executor model does the work and can consult a second model, the advisor. Anthropic has measured two generations of this setup on its SWE-bench Pro subset, and it helps to keep them apart.

The earlier pairing put Claude Sonnet 5 as executor with Claude Opus 5 as advisor. At default effort it ran on August 7, 2026, and was replicated exactly on August 8. A low-effort version ran once, also on August 8. Both are judged against one baseline: Claude Sonnet 5 without an advisor at its default effort, which scored 77.4% across two runs ten days later.

Our executor is Claude Sonnet 5.5, and the evidence for it is a smaller check. On September 24, 2026, Anthropic gave it a Claude Opus 5.5 advisor and one attempt at each of 20 problems. At `high`, its default effort, it never consulted. At `xhigh` it consulted on 3 or 4 problems, each time on its attempts with the most turns.

You may be tempted to fix that with the system prompt that the advisor tool documentation suggests for coding tasks. Anthropic tried it. The count at `high` remained zero, and at `xhigh` it moved from 3 to 4.

For solo numbers, Claude Sonnet 5.5 ran the benchmark the same day, twice at `high` and twice at `medium`, and none of its attempts was cut off by the 16,384-token per-turn cap. Those results are counted over 478 problems, as are the Claude Sonnet 5 results placed next to them.

Please log the consult count for each of our runs before comparing scores.

Best,
Daniel